# Side by side: sync and async calls to Claude on Google Cloud

The Anthropic Python SDK offers two clients for Claude Models on Google Cloud (Anthropic managed). `AnthropicGoogleCloud` is synchronous and `AsyncAnthropicGoogleCloud` is its async version. The examples below rely on Application Default Credentials, so run `gcloud auth application-default login` before trying them.

**Construction.** Both classes accept the same `project`, `location` and `workspace_id` arguments.

```python
from anthropic import AnthropicGoogleCloud, AsyncAnthropicGoogleCloud

client = AnthropicGoogleCloud(
    project="your-gcp-project", location="us-central1", workspace_id="wrkspc_..."
)
async_client = AsyncAnthropicGoogleCloud(
    project="your-gcp-project", location="us-central1", workspace_id="wrkspc_..."
)
```

**A complete response.** The sync client returns the message from `messages.create`. Its `content` is a list of blocks, and the blocks whose `type` is `"text"` carry the words to print.

```python
message = client.messages.create(
    model="claude-haiku-5-5",
    max_tokens=1024,
    messages=[{"role": "user", "content": "Hello!"}],
)
for block in message.content:
    if block.type == "text":
        print(block.text)
```

With the async client the call becomes `await async_client.messages.create(...)` with the same arguments.

**A streamed response.** Streaming delivers text in pieces through `stream.text_stream`. The sync form pairs `with` and `for`:

```python
with client.messages.stream(
    model="claude-haiku-5-5",
    max_tokens=1024,
    messages=[{"role": "user", "content": "Hello!"}],
) as stream:
    for text in stream.text_stream:
        print(text, end="", flush=True)
```

The async form changes both keywords, to `async with` and `async for`:

```python
async with async_client.messages.stream(
    model="claude-haiku-5-5",
    max_tokens=1024,
    messages=[{"role": "user", "content": "Hello!"}],
) as stream:
    async for text in stream.text_stream:
        print(text, end="", flush=True)
```

Moving from one client to the other thus touches the class name and the `await`, `async with` and `async for` keywords, while the method names and request arguments stay the same.